An engineer reading through a bank's slide-building setup sees detailed rules for company profile layouts and asks where the guidance on producing the PowerPoint file itself lives. The fsi-strip-profile skill, in the investment-banking plugin of Anthropic's anthropics/financial-services GitHub repository, answers in its closing note: "Reference the **PPTX skill** for PowerPoint file creation."

The fsi-strip-profile skill covers the strip profile, a company profile of 1-4 information-dense slides for pitch books, deal materials and client presentations. It sets out the workflow, the four-quadrant first page, font sizes, chart and table examples in the PptxGenJS JavaScript library, and a quality checklist. For creating the PowerPoint file, it directs Claude to the separate PPTX skill, so that is where the engineer should look.